**Legora on the Claude marketplace: a briefing**

Legora is one of the plugins listed on the Claude marketplace, at claude.com/marketplace/plugins/legora. Its listing sums up the purpose in one line: "Ask legal questions and get grounded answers with citations." The plugin's stated aim is to bring Legora's legal intelligence into Claude, and the listing offers an "Add to Claude" link for adding it.

*What it covers.* The plugin is built around the Legora MCP server, where MCP stands for Model Context Protocol and the server is the component through which Claude reaches Legora. According to the listing, that server supports two kinds of work. The first is legal questions. The second is jurisdiction-scoped research, meaning research confined to a particular legal jurisdiction.

*The condition attached.* The listing says that this support draws on Legora's legal research capabilities "where available." That qualifier is part of the claim, so the description should not be read as a promise that those capabilities are available in every case.

*What Claude can call.* A tool is a named action that a plugin makes available to Claude. The Legora plugin lists a single one, `ask_legora`, and no other tool appears under the listing's Tools heading. The name matches the plugin's one-line description, which centers on putting legal questions to Legora and getting cited answers in return.